**Finding an MCP server the organization already added**

When an organization has previously added an MCP server on claude.ai, a Claude Tag admin picks that server straight from the list instead of setting it up as a new custom connector. The admin opens **Organization settings > Claude Tag**, goes to the **Claude's connectors** tab in the **Claude's access** area, and clicks **Add** to see the available servers. Entries of this kind carry a **Custom** badge.